**Someone at a meeting mentioned asking questions of pathology slides through Claude. What were they talking about?**

That matches the Owkin connector in Claude for Life Sciences. It powers Pathology Explorer, which is an AI agent from Owkin. Pathology Explorer transforms H&E pathology slides into insights that you can query. It is intended for drug discovery and development as well as for clinical research. If your work involves H&E slides and you want to ask questions about them, Owkin is the name to look for among Claude's scientific research and discovery connectors.